A high school science teacher wants Claude's help drafting a mind map of next term's units, but the two other teachers in his department have to be able to revise it afterward, and he worries the drawing will stay stuck in his chat. With the Whimsical plugin for Claude, it does not. Everything created with the plugin is saved in the user's Whimsical workspace, where the user and their team can continue editing and collaborating. His mind map would therefore sit in his Whimsical workspace once it is made. He connects his Whimsical account, asks Claude for the mind map, and then works on it in Whimsical with his colleagues.